**Printing the resolved scope**

The resolved scope is printed by the eval runner ahead of each full pass in the `/claude-api hillclimb` loop, which iterates on a Claude-powered app against a fixed eval. It has four components, reflecting what the runner really resolved:

```
case count × reps × model × estimated cost
```

That output is checked against the plan the user approved. If a dry run arrives at a different case count from the plan, the loop treats the difference as a stop, not as a warning.